An online tutoring company is working through a suspected breach of an Owner's account in Claude Enterprise. After securing the account, the team audited its MCP tunnels and found an unknown token on the one that serves the lesson database. The Owner archived it. A later step of the response mentions checking tunnels again, and the engineer starts gathering fingerprints for that tunnel once more.

He can skip that work. The check of each tunnel compares the expected certificate authority (CA) fingerprints with **Certificates** on the tunnel's page and reviews each token, and a tunnel that has failed it needs no second check. The check runs when a step of the response calls for it, and afterward the team returns to the step that sent them there. For the archived tunnel, the remaining work includes removing its connectors, notifying Anthropic, deleting the stored credentials, and setting up a new tunnel.